**Decision guide: which response fits an Agent Proxy key problem**

Three situations lead an administrator to change the key of Claude Code's self-hosted Agent Proxy, and each has its own procedure. The choice depends on what may be exposed.

**Nothing is exposed.** This is a planned replacement. Put the new key in place, run `claude self-hosted-agent-proxy doctor`, and wait for its `API:` line to pass. Revoke the old key only after that.

**The key alone may have leaked.** The order reverses, and revocation comes first, in **Organization settings > Cloud environments**. Expect disruption: until a new key is in place, requests through the proxy can fail and runners can exit. Then place the new key, check it with `doctor`, and confirm that the proxy's `/readyz` endpoint answers `200`.

A new key doesn't finish this case. Saved credentials that apply to sessions in the key's environment need replacing as well. They are found in two places: Claude Tag bundles that apply to those sessions, and connectors added without a bundle that reach them. Rotate every secret and OAuth sign-in saved there at the service that issued it, and afterwards save the new value or sign in again.

**More than the key may be exposed.** Examples are the proxy's other files, its Kubernetes Secrets, and its cloud identity. The leaked-key steps are the wrong procedure here. Use the response for an exposed Agent Proxy machine, which treats everything the proxy had or saw as exposed and ends with a new proxy on a new VM or pod.